Hour-long meeting transcripts go in and five bullet points come out. That lopsided shape means a minutes-taking service on the Claude API runs short on input capacity long before anything else, and its queue needs to decide whether the next big transcript should go now or wait.

The queue can read three headers from the latest API response. `anthropic-ratelimit-input-tokens-remaining` tells it how many input tokens are left before rate limiting. `anthropic-ratelimit-input-tokens-limit` gives the most input tokens allowed within any rate limit period. `anthropic-ratelimit-input-tokens-reset` gives the time of full replenishment as an RFC 3339 timestamp.

The remaining value is rounded to the nearest thousand, so it can be slightly higher or lower than the true count. A scheduler that compares it with a transcript's size should leave a margin instead of treating it as exact.